**One Container or Two Layers: A Comparison**

Agent harnesses often run inside the same container as the filesystem they work on. Claude Managed Agents, Anthropic's managed service for production agents, separates the harness that calls Claude from the sandbox that executes code. Anthropic's Applied AI team describes the following differences.

| Concern | Single container | Claude Managed Agents |
|---|---|---|
| Credentials | They sit next to the code Claude generates | They are kept out of the sandbox entirely |
| Startup | A container is spun up for every session | Claude starts reasoning while the environment spins up in parallel |
| Runs with no tool use | They still pay for container setup | They skip the container entirely |
| Run history | The run dies when the container dies | Events go to a log outside the agent's process |

**Credentials.** In one container, a prompt injection could leak a token by convincing the model to read its own environment. Robust guardrails inside that container can protect against this, but the team considers decoupling much more secure. Managed Agents stores tokens for tools such as MCPs, CLIs, and GitHub repos in Vaults, and a proxy fetches and decrypts them only on demand. They are protected with envelope encryption before storage, and retrieving them requires a signed request token.

**Latency.** In Anthropic's testing, the decoupled design reduced time-to-first-token by roughly 60% in the median case (p50) and by over 90% in the slowest cases (p95).

**State.** Managed Agents works in events instead of request/response. Each model call, tool call, and result is appended to the log, so updates stream in real time and any session can be resumed later with no database or save-points to manage. An idle session's container is checkpointed, and history is preserved unless the session is deleted.